**Q: I found a folder called applying-brand-guidelines in Anthropic's cookbook repo. What is it for?**

It is an example custom skill in the anthropics/claude-cookbooks GitHub repository, defined in `skills/custom_skills/applying-brand-guidelines/SKILL.md`. A skill is an organized package of instructions, executable code and resources that gives Claude specialized capabilities for a specific task. This one applies consistent corporate branding and styling to generated documents, covering colors, fonts, layouts and messaging. Its sample brand is a made-up company, Acme Corporation, listed with the tagline "Innovation Through Excellence" and the industry Technology Solutions. The palette, fonts and stock phrases in the skill all belong to that sample brand.